A cycling route planner started returning 400 errors, but only after a rider changed region mid-chat. At that moment the app replaces the road-closure documents in its system prompt and resends the history, including the thinking blocks from Claude's earlier replies.

The app uses prompt caching in the Claude Messages API, with the retrieved (RAG) documents behind their own `cache_control` breakpoint, a marker that ends a cached segment. Swapping those documents edits earlier content. On Claude models with preserved thinking, a request that edits earlier content can get a 400 error when it sends thinking blocks back.

During a conversation on those models, send the change in a new message: leave the original documents in place and append the new region's closures as a fresh turn. Appending without touching earlier content also lets the existing cached segments for tools, instructions, documents and conversation be reused.